On a building site, the foreman approves a crane rental from a tablet while the same question sits open on the office manager's desktop. The developer of this construction-scheduling app wonders whether the desktop will keep waiting for an answer that no longer matters.

With the reference custom tool loop for Claude Managed Agents in TypeScript (beta sessions API, `@anthropic-ai/sdk` 1.19.0 or later), it won't. An approval is a `user.tool_confirmation` event with `result: "allow"` or `result: "deny"`. The loop takes the first processed one as the decision for that call, regardless of sender, and an allow ends a prompt that is still open for it. The desktop's prompt function, `approvedByUser(name, input, signal)`, receives an `AbortSignal` and should stop when it aborts.

Since any sender counts, API keys, Claude API access tokens and a self-hosted worker's cloud credentials must be unreachable for scripts, which could otherwise approve their own calls.